**Hi all, my team uses the Anthropic managed setup on Google Cloud, and I want to test fetching our review notices from a terminal before I script anything. What does the full request look like?**

This is the documented curl command for List Review Notices on Google Cloud (Anthropic managed). The endpoint is in beta, and it lists the compliance review notices that Anthropic has sent to organizations.

```bash
curl https://claude.googleapis.com/v1/projects/$ANTHROPIC_GOOGLE_CLOUD_PROJECT/locations/global/claudeOrganization/invoke/v1/compliance/review/notices \
    -H 'anthropic-version: 2026-10-21' \
    -H "Authorization: Bearer $(gcloud auth application-default print-access-token)"
```

Only one environment variable is involved, `ANTHROPIC_GOOGLE_CLOUD_PROJECT`, which puts your Google Cloud project into the URL path. Two headers follow the URL. One sets `anthropic-version` to `2026-10-21`, and the other sends a bearer token that the gcloud command prints when the shell runs the line.